**Questions owners ask about models and availability in Chat and Cowork unified**

The new unified Claude experience is an Enterprise plan feature, named Chat and Cowork unified in admin settings. A conversation starts as a chat and moves into a Cowork cloud session when the task calls for agentic work.

**Does our model allowlist stop applying once Claude moves to agentic work?**
No. The allowlist an admin sets covers chat and agentic work alike in the unified experience.

**What does Efficient mode change?**
It narrows the models that members can use in the unified experience to Sonnet and Haiku. New sessions begin on Claude Sonnet 5.5 with effort set to low.

**Will Efficient mode restrict other Claude products as well?**
It will not. The setting belongs to the unified experience, and other products are unaffected.

**Is Claude Sonnet 5.5 at low effort the permanent starting point in Efficient mode?**
Not necessarily. When lower-cost models become available, Anthropic may revise both the default model and the effort level to preserve the best balance of performance and cost.

**Why can't our admins turn on Chat and Cowork unified at all?**
Check whether the organization has zero data retention (ZDR), the HIPAA-ready configuration, or customer-managed encryption keys (CMEK). The unified experience is not available with any of the three, and such organizations continue with chat and Cowork in their current form.

**Is that limitation expected to change?**
Partly. HIPAA support is expected after general availability, and CMEK support is planned for a later release.